A comment in the config file of a screenplay-to-storyboard service reads "top model unavailable, do not enable," dated late June 2026. A new hire finds `claude-fable-5` commented out beneath it and asks whether the warning still applies.

The comment was overtaken on July 1, 2026, when Anthropic restored access to Claude Fable 5 and Claude Mythos 5. Anthropic published a statement about it at anthropic.com/news/redeploying-fable-5.

The two models had different audiences from their launch on June 9, 2026. Claude Fable 5 (`claude-fable-5`) was introduced as Anthropic's most capable model open to all customers, while Claude Mythos 5 (`claude-mythos-5`) was for Project Glasswing participants. The storyboard service is an ordinary customer, so Claude Fable 5 is the relevant one. The new hire can re-enable that line, send a test request and remove the stale comment.